**`maxTurns` / `max_turns` and commands in the Claude Agent SDK**

`maxTurns` (TypeScript) or `max_turns` (Python) sets the turn limit of a Claude Agent SDK query. When a command dispatched with `/<name>` reaches that limit, the query finishes with an error result in place of `success`. If a command might get there, you have two options: set the limit high enough for the work to complete, or wrap the `query()` loop in `try`/`catch` (TypeScript) or `try`/`except` (Python).

```typescript
import { query } from "@anthropic-ai/claude-agent-sdk";

try {
  for await (const message of query({
    prompt: "/code-review",
    options: { maxTurns: 2 }
  })) {
    console.log(message);
  }
} catch (error) {
  console.error(`Session ended with an error: ${error}`);
}
```